A paralegal named Tomás wants to build a small gadget for his office but assumes that, having never programmed, he can't. Mark Pike, a product lawyer on Anthropic's legal team, is a counterexample. As described in Anthropic's December 2025 article on its legal team, Pike built the vintage payphone that sits on his desk, and he doesn't know how to code. Tapping a "legal challenge coin" against the phone makes it ring; an AI bot then answers, works out what the caller needs, and routes them to the right attorney. Pike doesn't describe this as learning to program. "I partner with Claude to tackle certain projects that involve coding, but I am not the one coding," he says. "I'm just very good at troubleshooting."